**Which tools does the Fiverr MCP expose?**

Fiverr's MCP, which helps users find and hire freelancers from a conversation with Claude, provides seven tools. Its listing in the Claude marketplace on claude.com names them as follows:

```
find_freelancers
get_seller_profile
get_seller_reviews_summary
list_seller_gigs
list_seller_reviews
take_brief_to_mira
talk_to_mira
```

The last two refer to Mira, Fiverr's AI headhunter, who matches users with suitable freelancers or teams for more complex or ambiguous projects. Payment is handled outside these tools: all payments and project checkout happen on fiverr.com.